Bill Pieroni, DXC's Global AI, Strategy & Growth Executive, explained why speed matters in DXC's Claude-powered workers' compensation calculation by pointing to the people waiting on it. "These are injured people," he said in Anthropic's DXC customer story. "This is making a real difference. These people need this money. They can't wait for it. It's not about compliance. It's about doing the right thing for the insured."